**In the Zoom plugin's RTMS transcription examples, `sampleRate: 1` is a code for 16kHz rather than a literal rate, right?**

Right. The RTMS examples in the Zoom plugin (anthropics/knowledge-work-plugins) pass numeric codes to `client.setAudioParams` on the `@zoom/rtms` client when preparing audio for transcription. `codec: 1` selects L16 (PCM), `sampleRate: 1` selects 16kHz, and `channel: 1` selects mono. The AssemblyAI and local Whisper examples set just those three. The Deepgram example adds a fourth, `dataOpt: 1`, which requests the mixed stream:

```javascript
client.setAudioParams({
  codec: 1,          // L16 (PCM)
  sampleRate: 1,     // 16kHz
  channel: 1,        // Mono
  dataOpt: 1         // Mixed stream
});
```